# Troubleshooting: an allowed action has no effect with a workspace ARN (Claude Platform on AWS)

**Symptom.** An IAM `Allow` statement lists the correct `aws-external-anthropic` action, but the principal still cannot call the route. The statement's `Resource` has this form:

```text
arn:aws:aws-external-anthropic:{region}:{account-id}:workspace/{workspace-id}
```

**Cause.** Some actions on Claude Platform on AWS are account-scoped, meaning they apply at the account level and cannot be granted through a workspace ARN. Check whether yours belongs to one of these groups:

- **User profiles.** All six actions for `/v1/user_profiles`, such as `GetUserProfile` and `CreateUserProfileEnrollmentUrl`, are account-scoped in the same way as `ListWorkspaces`.
- **External keys.** `RegisterKey`, `GetKey`, `ListKeys`, `UpdateKey`, and `DisableKey` manage customer-managed encryption key (CMEK) registrations, and a workspace ARN has no effect on them.
- **Activity Feed.** `ListComplianceActivities` reads the Compliance API's organization-wide audit log and also ignores a workspace ARN.
- **Safety Cases.** The actions for reviewing messages flagged by automated safety monitoring cannot be narrowed to one workspace or one region.

**Fix.** Move the action into a statement with `Resource: "*"`:

```json
{
  "Effect": "Allow",
  "Action": "aws-external-anthropic:ListComplianceActivities",
  "Resource": "*"
}
```

A managed policy containing the `List*` wildcard also supplies this particular action.

Before applying the fix to Safety Cases actions, confirm that you trust the principal with every Safety Case and flagged message in the organization, since no narrower scope exists.

**If the Activity Feed still fails.** `GET /v1/compliance/activities` returns an error until your organization has set up the Compliance API, so complete that setup even when the IAM policy is correct. The feed it then returns includes access transparency events.